Aggregate non-inferiority is the evidence standard for cutting Claude's effort level in an eval-driven cost-reduction search. It means that overall eval quality at the lower effort is no worse than at the current setting, measured over multiple runs. Per-case reads, which judge the cut by whether individual cases passed or failed, are never a valid basis. Failures at lowered effort move between runs, so a single case's outcome does not reliably show what the change did.